**My custom skill upload for Claude is almost ready. Do I just zip up SKILL.md and the scripts together?**

Not loose like that. Claude accepts a custom skill (a folder holding a `SKILL.md` instruction file plus optional scripts and references) as a ZIP file, and the skill directory itself has to be the top-level item in that archive:

```
my-skill.zip
└── my-skill/
    ├── SKILL.md
    └── scripts/
```

Before you create the ZIP, compare the folder's name with the `name` field in the `SKILL.md` frontmatter. They must be identical, so a skill whose frontmatter says `name: my-skill` belongs in a directory called `my-skill`.